**Onboarding letter: reading tool blocks in our Claude API browsing agent**

Welcome to the team. Our agent fills in vendor order forms in a browser and sometimes consults the web. Three things will help you read its traces.

First, ask of every tool who executes it. Claude Platform has user-defined client tools, Anthropic-schema client tools and server-executed tools. The two client kinds run in our code, and the server kind runs at Anthropic. Our `lookup_vendor` tool is user-defined, `browser` is Anthropic-schema, and `web_fetch` is server-executed.

Second, do not let the name "Anthropic-schema" mislead you. Anthropic publishes the interface for `browser`, as it does for `computer`, `bash`, `text_editor` and `memory`, but every action happens only because our application performs it and replies with a `tool_result` block. We chose it over a homemade click-and-type tool because the schema is trained-in. Claude has been optimized on thousands of successful trajectories with these exact signatures, so it calls the tool more reliably and recovers from errors more gracefully.

Third, one trace pattern looks like a bug and is not. You will see a response with `stop_reason: "tool_use"` holding a `tool_use` block for `browser` next to a `server_tool_use` block for `web_fetch` that has no result. Claude asked for both in one group of parallel calls, and in that situation control returns to us before the fetch takes place. Perform the browser action and send back its `tool_result`. The API runs the fetch after it receives our client results. Do not fetch the page yourself or write a `tool_result` for it.